`wait` is always the name of the wait tool used with async tools in the Claude Messages API. A custom tool with that name collides with it when both are in `tools`, and the request fails with the 400 error `Tool names must be unique`. The custom tool is the one to rename. The same error covers any two tools that share a name. Whenever a tool gets a new name, update its earlier calls in `messages` to match.